The performance-report skill in Anthropic's Marketing plugin gives Claude four formatting instructions for a marketing performance report. Claude is told to use tables for data and to bold key numbers and trends. The executive summary should stay concise, suitable for forwarding to leadership. If the user provided a lot of metrics, Claude should include a "detailed appendix" for the granular data.